**Q: I'm new to OAuth. Why does an MCP authorization flow care whether my client lists `refresh_token` as a grant type?**

The reasoning comes from SEP-2207, "OIDC-Flavored Refresh Token Guidance," a Final Model Context Protocol (MCP) proposal created on 2026-02-04. Its rationale starts from the fact that OAuth 2.1 requires clients to register the grant types they support. If a client doesn't support the `refresh_token` grant, the proposal concludes that one of two things is true: the client cannot store refresh tokens securely, or it has no mechanism to use them. For that reason, a client that intends to use refresh tokens and can store them securely SHOULD include `refresh_token` in its `grant_types` metadata. SEP-2207 is a historical record, and the current MCP specification holds the authoritative requirements.